Tracking cost or analyzing efficiency at the level of model requests in Claude Managed Agents relies on four counts: `input_tokens`, `output_tokens`, `cache_read_input_tokens` and `cache_creation_input_tokens`. They are grouped in an object like the one below, and the event around it also includes `is_error`, `model_request_start_id` and `processed_at`.

```json
"model_usage": {
  "cache_creation_input_tokens": 0,
  "cache_read_input_tokens": 6656,
  "input_tokens": 3571,
  "output_tokens": 727
}
```

This `model_usage` object comes with the `span.model_request_end` event.